Before the 2-year mark of a project, a scientist should already have talked with mentors about how the work will be evaluated. Framing the criteria explicitly at that stage is meant to prevent years of misalignment. This guidance, labelled "Articulate Early," is a key principle of Optimization Function Selection, a file in the scientific-problem-selection skill that ships with the bio-research plugin in Anthropic's knowledge-work-plugins GitHub repository.